Yusuf maintains a weather-alerts agent for a sailing app. Its scripts read a forecast provider's token from an environment variable, and he never put that token on any machine, because he stored it on the platform. He is drafting a plan to run the scripts on the company's own servers and has marked the token as "no change."

That line needs correcting. Yusuf has been using environment variable credentials in vaults, which Claude Managed Agents (beta) offers as a cloud environment feature. His plan calls for a self-hosted sandbox, where a worker program that he runs executes the agent's bash and file tool calls, and vault environment variable credentials stop working there. He must arrange another way for the scripts to get the token. The credentials that his application uses to call the platform (an API key, AWS credentials, or Google Cloud credentials) are separate, and they do carry over.